**Q: My assumption is that when I use the Ankra plugin in Claude, Claude is the only model doing any of the work. Is that right?**

A: No. According to the Ankra plugin's listing in the Claude marketplace, some of the plugin's tools pass work to Ankra AI. Ankra AI is a model service run by Ankra AB through OpenRouter and Groq. The listing says this of some tools rather than all of them, and it points to the plugin's README for the details. To find out whether a particular tool hands work to Ankra AI, check that README, which says which tools do so.